The output template of the proposal-builder skill, part of Anthropic's Small Business plugin, fixes the order of the review that Claude gives the business owner. Comparables are the past jobs used to set the price.

```
## Proposal — <customer>, <job in four words>

**<total>** · <one line on how it was priced>

Based on: <the comparables used, with dates and amounts>

### Open assumptions

- <assumption> — <what happens if it's wrong, in dollars>

### Worth knowing before you send

- <risk, in plain terms>

<DOCX and PDF attached.>

<Send question.>
```

The review opens with the heading and the bold total, and it closes with the attachments and the send question.